**stop_reason "tool_use" in programmatic tool calling**

`stop_reason` has the value `"tool_use"` when the script in programmatic tool calling calls one of your tools. In this Claude API feature, Claude writes the script and the code execution tool runs it in a container, but your own code still runs the tool. The result you send back goes to the script, not to Claude. Because the script can run tools in parallel, a single response can hold more than one tool call, so your handler should run each call it finds.